`{"type": "deny", "reason_code": "indeterminate"}`, nested in an `evaluation` whose `type` is `auto`, describes a Claude Managed Agents tool call that the server could not reach a determination on and did not hold for approval. One example of a cause is an organization that is out of credits or at a spend limit. The event's top-level `evaluated_permission` is `"deny"`.

```json
"evaluation": {
  "type": "auto",
  "evaluated_permission": { "type": "deny", "reason_code": "indeterminate" }
}
```